**Reporting on blocked hosts in Claude Tag without over-classifying**

A report built from a Bundle's domain entries can sort them into allow and block, and into editable and read-only. It can't reliably add a column for "needs approval." In the Claude Tag API, a beta open only to Claude Enterprise organizations, entries with that setting look like every other read-only block entry and turn requests away in the same manner. The most that the data supports is this: an entry whose `action` is block and whose `read_only` is `true` could have an approval requirement.